**Q: What does the Explore agent in Claude Code do, and which tools does it have?**

Explore is a built-in subagent: a fast agent optimized for searching and analyzing codebases. Its purpose is file discovery, code search and codebase exploration. Claude delegates to it when it needs to search or understand a codebase without making changes, which keeps the exploration results out of your main conversation's context.

Its tools include Bash and MCP tools. It doesn't have Edit, Write or NotebookEdit. For tasks that need both exploration and modification, Claude delegates to the built-in general-purpose subagent instead, which has every tool available to subagents.